"Mobile Chat and Video with Native SDK" is the Zoom plugin's scenario for a customer mobile app that can launch Zoom Contact Center chat or video and recover from interruptions. The plugin is partner-built and lives in Anthropic's knowledge-work-plugins repository. The scenario's first three steps are to initialize the SDK context at app startup, build a `ZoomCCItem` for the channel, and then initialize the service, attach delegates or listeners, and launch the UI.